A permission outcome accompanies each custom tool call in Claude Managed Agents (beta), where a custom tool is a tool your own code runs. The SDK worker for self-hosted sandboxes acts on that outcome, though only in certain SDK versions. A worker you build yourself should be written to behave the same way and act on the outcome of every call.